Who receives a gift card when the trial participant is a minor: the child or the parent/guardian? A similar question arises for incapacitated adults, where payment may go to the participant or to a legally authorized representative or guardian. A protocol that offers compensation or incentives should answer these questions and describe the amount, the form and the timing relative to study activities, for non-financial incentives as well as financial ones. This is asked for in Section 5.5 of the NIH/FDA protocol template in Anthropic's Clinical Trial Protocol skill.